`is_error` results are not something you send for server tools on the Claude API; that duty applies to client tools, which your code runs. When a server tool, one Claude runs internally, meets a problem such as a network issue during web search, the API places the error inside the tool's result block. In most cases Claude then moves on with a different approach or explains the situation to the user.